A capacity planner, Elena, needs numbers before a design review. She wants to know how much data her BlueField setup can move over RDMA and how long compression operations take.

The doca-bench skill in the NVIDIA DOCA plugin, listed in the Claude marketplace, runs the `doca_bench` tool for measurements like these. One condition applies: the listing specifies DOCA 2.7.0 or newer, so Elena first confirms her installed version. The skill measures four things, namely throughput, bulk latency, precision latency, or maximum bandwidth. It can take those measurements for RDMA, Compress, AES-GCM, SHA, DMA, EC, Ethernet, Comch, or GPUNetIO. Elena's first question corresponds to throughput or maximum bandwidth for RDMA, and her second corresponds to bulk latency or precision latency for Compress. Both RDMA and Compress appear in the list of supported targets.